With customer-managed encryption keys, a Claude Enterprise organization's local session transcripts in the Compliance API are encrypted under the organization's own key and returned as usual. If the key becomes unusable, for instance disabled, revoked, or unreachable, `GET /v1/compliance/apps/sessions/local/{session_id}/messages` returns 503 Service Unavailable for the affected pages in place of transcript content. It never labels those messages `not_captured`. The list and retrieve endpoints, which return metadata, are unaffected.